Patent claim drafting is outside the scope of Anthropic's IP Counsel plugin; its patent option is described as freedom-to-operate (FTO), infringement triage and portfolio maintenance. The other choices are open source (license compliance, copyleft obligations, outbound OSS), trade secret (classification, misappropriation response, policy), copyright (registration, DMCA, licensing, fair use triage), trademark (clearance, prosecution, enforcement, brand watch), and all of the above. This menu appears in Part 1 of `cold-start-interview`, the setup skill of the ip-legal plugin in the claude-for-legal repository.